**From a product strategy angle, what does Zoom say it gains from working with Anthropic when it already uses several LLMs?**

Zoom Product Manager Will Siegelin named two gains in Anthropic's case study on Zoom, both within Zoom's federated approach, its practice of using Claude alongside other third-party models. On speed, he said that partnering with Anthropic along with other LLMs "has allowed us to keep rapidly innovating and respond to customer requests for new features quickly, which really differentiates us in the market." On enterprise customers, he said: "Deploying Claude models as part of our federated approach allows us to offer more enterprise-grade AI capabilities while meeting our largest customers' high standards for intelligence, reliability and security."